**Q: Claude Tag finished and the answer looks fine. Can I just use it?**

Review it first, and look harder when more is at stake. A result posted in a thread shows up without the dashboards or documents you would normally compare it against, so looking fine isn't much of a test.

If you built verification into your request, follow the links, files or queries that Claude Tag cited to see how it arrived at the answer. When a result needs adjusting, read Claude's checklist, the progress message it updates during longer tasks, to see what it actually did.